**Can PR Steward fix CI but stay away from review comments?**

Yes. PR Steward is the agent that works on GitHub pull requests you open, and its toggles are under **PR Steward** in **Settings > Code** on claude.ai. For **How much should Steward do on its own?**, select **Customize**, then turn off whatever you don't want. Every toggle starts on:

- **Failing CI and merge conflicts**
- **Findings from Code Review and other review bots**
- **Reviewer comments**, with **Reply and resolve threads** beneath it, which needs **Reviewer comments** on
- **Include your draft PRs**

For your case, turn off **Reviewer comments**. Two cautions apply. A repository's `.claude/skills/steward/SKILL.md` instructions file can say something else. Also, **Customize** makes PR Steward follow each repository's setting for when to start.